Exporting data from a Claude Team or Enterprise organization, or handing Primary Ownership to another account, begins with a request that only one role may make. Holding the Owner role is not enough, and Admins and Users are excluded too. Both requests must come from the organization's single Primary Owner, who can be identified under Settings > Account.